`chronograph-fund-quarterly-review-pack` belongs to Chronograph GP, a plugin in the Claude marketplace for private capital general partner teams. It generates a consolidated quarterly review pack for a single fund using Chronograph data. The pack has two parts: a fund-level summary, and a one-pager section for every portfolio company that is in the fund.